OpenTelemetry tracing in the Anthropic PHP SDK produces a span, the unit of work recorded in a trace, for each request that the SDK sends. The condition is that your application registers an OpenTelemetry tracer provider. Once a PHP application has that provider registered, its calls to the Claude API through the SDK show up as spans.